**Decision guide: where should text go in a Claude API citations request?**

The citations feature of the Claude API, available on all current Claude models, returns structured references to the documents that you supply. Two questions settle how to send a given piece of text: whether Claude should be able to cite it, and who should decide where the citable pieces begin and end.

**The text should be citable, and sentences are good units.** Send a plain text document. The API splits it into sentences automatically, and citations cover one sentence or several together.

**The text should be citable, but sentence chunking suits it poorly.** Send a custom content document. This type exists for documents that don't work well when split into sentences.

**You need to fix the smallest piece that can be cited.** A custom content document is again the right choice. You define chunks of any size, so the minimum citation unit is yours to set. Plain text offers no such control, because its chunking is automatic, while custom content gives complete control over granularity.

**The text describes a document and should never be cited.** Put it in the document's `context` field. Claude can draw on `context` when it generates a response, but the field's content is not available for citation.

| Need | Where the text goes |
|---|---|
| Sentence-level citations with no chunking work | Plain text document |
| Chunks of your own size | Custom content document |
| Material that splits badly into sentences | Custom content document |
| Background about a document, usable but uncited | `context` field |